**Q: Which models are allowed to advise a Claude Mythos 5.2 executor? I was hoping to reuse the advisor we've had since the 5.1 release.**

Only two qualify: `claude-fable-5-2` and `claude-mythos-5-2`. With the advisor tool, which is in beta, the executor is the model running your request and the advisor is the model it gets advice from. The advisor must be at least as capable as the executor. For a Claude Mythos 5.2 or Claude Fable 5.2 executor, every other advisor returns a 400 `invalid_request_error`, and that includes Claude Fable 5.1 and Claude Mythos 5.1.

Set `model` in the advisor tool definition in the same change that upgrades the executor. Apply it to new conversations, because the change edits `tools`, and resending earlier thinking blocks afterward fails the prefix check.